**Q: Has Anthropic put out anything aimed at business leaders who want to use AI agents across a whole company?**

Yes. On April 30, 2026, Anthropic published an article titled "Building AI agents for the enterprise." The article is a short introduction to a longer guide. That guide describes how leading organizations are using AI agents to transform their work, and it explains how Claude Cowork, an Anthropic product, brings these capabilities to every team. Anthropic says it put the guide together to help leaders chart a path for enterprise AI transformation, and it draws its examples from L'Oreal, Lyft, and Rakuten.